**A rule that allows Amazon VPC's DNS can stop your sandboxes**

Say you added a network policy that lets pods reach `169.254.169.253` or `fd00:ec2::253`, Amazon VPC's DNS, on TCP port 53. If it also covers self-hosted Claude Managed Agents sandbox pods, they won't start in the `closed` or `gateway` egress mode. The same holds for `169.254.169.254`, which is Google Cloud's DNS, and `168.63.129.16`, which is Azure's. Leave sandboxes out of the policy, or out of the host firewall rule if that is what opens the address. The mechanism that refuses the pod is the sandbox's startup check.